Seating three hundred wedding guests around family feuds is hard, and a planning app asks Claude to work it out. The developer wants deeper reasoning for large events, so she adjusts `output_config.effort` up and down. The amount of thinking in the responses doesn't move. Her Claude API requests also include this:

```json
{
  "thinking": {"type": "enabled", "budget_tokens": 2048}
}
```

Those lines turn on extended thinking, a deprecated setting for earlier models, and with extended thinking the budget sets the depth of thinking. The value to change is therefore `budget_tokens`, for example from 2048 to 8000 for the biggest guest lists. Unless interleaved thinking is in effect, `max_tokens` must stay greater than the budget.

Claude Opus 4.5 (`claude-opus-4-5-20251101`) deserves a separate note: on that model, effort shapes the whole response and works together with the budget.